Claude Desktop 20.24353.0 or later widens the set of Enterprise Admin Console changes that apply without a relaunch. Examples are changes to the organization's instructions, changes to the allowed SSH hosts, and changes to many managed MCP servers. The Enterprise Admin Console is the browser-based console in which Anthropic hosts an organization's Claude Desktop 3P configuration. The MCP case covers many managed servers rather than all of them.